`client.beta.environments` and `client.beta.sessions` are the Python SDK namespaces for working with cloud environments in Claude Managed Agents. The first creates environments, the sandbox configurations where agents run, and the second starts sessions that use them. Both belong to the Managed Agents beta, whose header is `managed-agents-2026-04-01`. Three platforms offer it, each in beta: the Claude API, Claude Platform on AWS, and Claude Models on Google Cloud (Anthropic managed).